**I have an ID that starts with `estrg_` from registering our bucket. How do I turn that into a current status with the Anthropic Python SDK?**

That ID names an External Storage, which is Anthropic's record of your Enterprise Frontier Safeguards (EFS, in beta) customer-owned bucket rather than the bucket itself. Retrieve the record through the Admin API and read `status.type`:

```python
client = anthropic.Anthropic()

storage = client.beta.organization.external_storage.retrieve(
    "estrg_01SDCCSbTxrXDpWc1phhtcfK"
)

print(f"status: {storage.status.type}")
```

Swap in your own ID. The value is one of `pending_configuration`, `available`, `active`, or `draining`, each matching a status under **Storage destinations** in the Claude Console. Note that `active` can show before objects actually arrive in the bucket.